Deciding on a Claude Enterprise member's request for a higher spend limit depends on who asked, what cap they have now, and how much they have spent this period. All three arrive with the pending request itself, which saves a separate call. The requester appears as `actor.user_id`, while the effective cap (`amount`) and the spend so far (`period_to_date_spend`) sit in a live `spend_summary`. With the Python SDK, the Spend Limits API call that retrieves these requests is:

```python
client = anthropic.Anthropic()

pending = client.beta.organization.spend_limits.increase_requests.list(
    status=["pending"], limit=100
)
```